**Should I steer clear of features with the "qualified" label to stay inside our Legacy ZDR arrangement?**

There's no need. Claude API features whose zero data retention (ZDR) eligibility reads "Yes (qualified)" can be used under Legacy ZDR. The qualifier means that the feature keeps a minimal, documented set of technical data. It does not keep your prompts or Claude's outputs.

Two examples show what that data looks like. Cache diagnostics (`diagnostics` on `/v1/messages`) briefly retains a fingerprint of cryptographic hashes and token-count estimates for comparison against the next request. Structured outputs caches only the JSON schema, for up to 24 hours since last use.